**Test plan: schema mismatches in an app built on the Python tool runner**

The application under test uses the beta tool runner in the Claude Python SDK, which loops over Messages API calls and runs tools automatically. In rare cases a response doesn't match the schema the app supplied. Models later than Claude 5.5 can report that with the stop reason `schema_enforcement_failed`. The cases below check that the app copes.

*Precondition.* The installed SDK is the latest version. Versions released before August 26, 2026 can execute the failed turn's tool calls, an unfinished call included, so a test run on one of them says little about current behavior.

*Case 1: the run ends quietly.* The runner exits its loop at this stop reason, provided app code didn't change the messages in that turn. The app has to look at the final message to notice:

```python
final_message = runner.until_done()
if final_message.stop_reason == "schema_enforcement_failed":
    print("Output did not match its schema")
```

Pass if the mismatch is detected and the output isn't treated as a good answer.

*Case 2: the run raises.* When a JSON output format is set, the runner can raise a parse error in place of a clean exit. Pass if the app handles that error as well.

*Case 3: the stream fails.* Wherever message threads are available, the runner uses one by default, and some streams there end with an API error on a mismatch. Pass if streaming code survives that ending. The runner can also operate without a thread, and a deployment configured that way should be tested as deployed.

*Case 4: the retry.* Pass if the app creates a fresh runner whose messages leave out the failed turn.